An e-commerce company has services in several languages on Google Cloud, and each contains hand-written code that trades a Google identity token for Claude API access and renews it. The copies keep drifting apart.

The Anthropic SDKs already run this exchange and refresh loop for Workload Identity Federation (WIF), which swaps a workload's identity token for a short-lived Claude API access token. Each SDK does so when given its identity token option:

- Python: `identity_token_provider`
- TypeScript: `identityTokenProvider`
- PHP: `identityProvider`
- C#: `IdentityTokenProvider`
- Go: `option.WithFederationTokenProvider()`
- Java: `IdentityTokenConfig`
- Rust: `.identity_token()`

Where the option accepts a token provider, the team should pass one that returns a fresh identity token from the Google Cloud metadata server. Google identity tokens last roughly 1 hour, and with a provider the SDK calls it again and repeats the exchange before expiry.